**I can't find Files or Skills among the Managed Agents RPM groups. Are they unlimited, or do they get the 600?**

Neither. On the Claude API, the Files and Skills endpoints use the standard tier-based rate limits, even when you call them as part of a Managed Agents project. The per-organization requests-per-minute (RPM) limits of Claude Managed Agents apply to other resources: Agents, Sessions and Vaults (300 RPM for creates, 600 RPM for other operations) and Environments (60 RPM, at most 5 concurrent). To size Files or Skills traffic, look at the standard rate limits for your tier: https://platform.claude.com/docs/en/api/rate-limits. These two APIs are also out of beta and need no beta header, unlike the Managed Agents endpoints.